**`platform_api_key_created`**

`platform_api_key_created` is the activity type that the Claude Compliance API uses, in the feed at `GET /v1/compliance/activities`, to record that an API key was created. Its `api_key_id` string is the tagged ID of the created key. Three optional fields may accompany it: `principal_id` and `principal_type`, which describe the identity that an identity-linked key acts as, and `scope`, which says whether the key belongs to one workspace or to the whole organization.

```
GET /v1/compliance/activities?activity_types[]=platform_api_key_created
```